After a careless delete wiped a folder of test fixtures, Jonas wanted his own check to look at shell commands before Claude Code runs them, for everyone on the project. Posting reminders in the team chat hadn't helped.

A hook fits. In Claude Code, a `PreToolUse` hook with the matcher `Bash` runs before every Bash tool call, and the script it runs can block the call. Jonas writes the script at `.claude/hooks/block-rm.sh` inside the repository and points to it from the team's `.claude/settings.json`:

```json
{
  "hooks": {
    "PreToolUse": [
      {
        "matcher": "Bash",
        "hooks": [
          {
            "type": "command",
            "command": "\"${CLAUDE_PROJECT_DIR}\"/.claude/hooks/block-rm.sh"
          }
        ]
      }
    ]
  }
}
```

The settings file only names the script, so the script has to be in the repository as well. Once both are committed, everyone who clones the repository gets the same hook.